**Q: We want to build an internal dev tool where someone types "change this code" and the edit lands in the actual files, like the AI features in modern editors. Which Claude feature fits?**

Look at the Text Editor Tool. It's Claude's built-in tool for file system access and text editing, and it makes it possible to build AI-powered development tools similar to modern code editors with integrated AI features. A user asks for code changes, and they get implemented directly in the file system.

Plan for the implementation work: Claude has the tool's JSON schema, while your team writes the functions that view, edit and create files. Choose the version by model, with `text_editor_20250728` for Claude 4 and later and `text_editor_20250124` for earlier Claude models.